Before scheduling a large nightly sync, an operations engineer at a logistics firm has two questions: how much of the daily call allowance is left, and roughly how many records she will be moving. In the Salesforce REST API, as documented by the salesforce plugin in Anthropic's claude-tag-plugins repository, `GET /limits` returns the org's limits, including `DailyApiRequests`, `DataStorageMB` and `DailyBulkApiBatches`. Each limit comes with a `Max` value and a `Remaining` value, so she can compare what is left with the ceiling. For volume, `GET /limits/recordCount` takes an `sObjects` parameter holding comma-separated API names of objects. The counts that it returns are approximate. Both paths sit under `/services/data/vXX.0/`.

```
GET /limits
GET /limits/recordCount?sObjects=Account,Opportunity
```